**Q: What does a bare-bones Claude Managed Agents agent look like in Python? I'd like a small starting point to build on.**

A minimal agent has a `name`, a `model` and a `tools` list containing the agent toolset, whose type is `agent_toolset_20260401`. With the Anthropic Python SDK:

```python
import anthropic

client = anthropic.Anthropic()

agent = client.beta.agents.create(
    name="Coding Assistant",
    model="claude-opus-5-6",
    tools=[
        {
            "type": "agent_toolset_20260401",
            "default_config": {"enabled": True, "permission_policy": {"type": "auto"}},
            "configs": [
                {"name": "web_fetch", "enabled": False},
                {"name": "web_search", "enabled": False},
            ],
        },
    ],
)
```

This agent runs on `claude-opus-5-6`, enables the toolset by default, and switches off both web tools. It uses the `auto` permission policy, under which a tool call can pause for your approval. Save `agent.id` for the sessions you start later.